A new analyst starts on Monday at a market research firm, and Tomás, who writes the onboarding automation, wants his script to place her in the analysts' group.

Among the Claude API's organization endpoints, Add RBAC Group Member does this. It adds a User to an RBAC Group, and it is called with POST on the group's members path:

```
POST /v1/organizations/rbac_groups/{rbac_group_id}/members
```

Tomás puts the ID of the analysts' group in place of `{rbac_group_id}`.

Before relying on the script, he has to check where the group came from. Membership of groups provisioned by an identity provider, which have source type `"scim"`, cannot be modified via the API. If the analysts' group has source type `"scim"`, this POST request cannot add the new hire to it, so the restriction decides whether his script can handle this step at all.